Yoodli moved its real-time AI roleplays from Claude Sonnet to Claude Haiku 4.5. The shift didn't change the quality of the conversations, because Sonnet had already set that bar. What changed was the feel of the interaction. Faster responses keep learners in the flow of the conversation rather than waiting on the system, which makes practice sessions feel more like real calls.